A bookkeeper asked Claude to fill a large ledger sheet in Excel, grew impatient, and pressed Stop. Excel stayed busy anyway. The day before, Claude had reported a timeout and Excel had also kept churning.

Both cases have the same explanation. Claude for M365 hands a step to Office and waits for it. Stop ends Claude's wait, and so does a timeout, which Claude reports when its wait limit is reached. Neither one ends the step that Office already started, so Office goes on running it.

After a timeout, the bookkeeper should follow three steps in order. First, wait until Office responds again. Second, save the file. Third, ask Claude for M365 for a smaller step than the one that timed out.